# How to build a Claude Desktop SSH link for your team

These steps produce a `claude://code/new` link that opens Claude Desktop's new-session page on an SSH host, where Claude Code runs on the remote machine. Recipients need Claude Desktop v2.110.0 or later.

1. **Name the host.** Set `ssh_host` to `host` or `user@host`, written the way you would enter it in Desktop's **SSH host** field. When several people will open the link, leave the username off so that everyone logs in under their own account.

2. **Add a port if you want to name one.** The optional `ssh_port` accepts a number from 1 to 65535.

3. **Choose a folder.** The optional `ssh_folder` refers to a folder on the remote machine. Begin the value with `/` or `~/`, or use `~` alone.

4. **Write a starting prompt.** Put URL-encoded text in the optional `q` parameter, so that a space becomes `%20`. Desktop places this text in the prompt box without sending it. Keep in mind that it replaces any text the recipient has typed there and not yet sent.

A team link assembled this way:

```text
claude://code/new?ssh_host=dev.example.com&ssh_port=2222&ssh_folder=~/project&q=Run%20the%20tests
```

5. **Send instructions with the link.** Because anyone can write one of these links, tell recipients what to verify. When Desktop asks them to confirm the connection, they should check the host and the folder first. Before they send anything, they should read the prompt and check the selected environment.